Preparing a gateway test for self-hosted Claude Managed Agents starts with a separate settings file. It takes the server's `mcp` and `agent_identity` sections, plus `limits.mcp_call_timeout` when the server sets it, and nothing else. Its `key_file` becomes the local path of the signing key, such as `./agent-identity/signing-key.pem`, or `./compose/agent-identity/signing-key.pem` if the directory was moved into `compose`. Pick an agent that the gateway allows, and add `sudo` for a root-owned key. The command that then sends valid and invalid agent tokens is `check-gateway`:

```bash
./cma-server check-gateway -config check-gateway.yaml -agent agent_011CYm1BLqPXpQRk5khsSXrs \
  -url https://mcp-gateway.example.com/tickets
```